**Q: What do the numbers mean on the candidate scoring scale in the job-post-builder skill?**

The scoring rubric in job-post-builder, a skill in Anthropic's small-business plugin, rates each competency from 1 to 5:

| Score | Label | What it means |
|---|---|---|
| 5 | Exceptional | Exceeds bar; would be a top 10% hire for this competency |
| 4 | Strong | Clearly meets bar; evidence is specific and compelling |
| 3 | Meets bar | Adequate evidence; some gaps but nothing disqualifying |
| 2 | Below bar | Gaps are significant; would need close management in this area |
| 1 | Does not meet bar | Clear deficiency; would be a blocker for this role |

The "top 10% hire" wording for a 5 refers to the competency being scored.